# Worked example: tracing an update to an existing library entry

A member has revised a skill that is already in the organization library and submits the new version. The excerpts show selected fields of the resulting activities in the Compliance API feed, `GET /v1/compliance/activities`, with placeholder IDs.

```json
{
  "type": "org_library_submission_created",
  "library_submission_id": "<submission>",
  "source_kind": "skill",
  "updates_published_plugin_id": "<existing entry>"
}
```

Because `updates_published_plugin_id` is set, this proposes an update to the named entry. For a new entry, the field would be unset.

```json
{
  "type": "org_library_submission_resolved",
  "library_submission_id": "<submission>",
  "decision": "accepted",
  "publish_policy": "review",
  "audience": "unspecified",
  "installation_preference": null,
  "installation_preference_group_ids": [],
  "publish_completed": false,
  "published_plugin_version_id": ""
}
```

Here `publish_policy` describes this resolution, regardless of the organization's setting. The value "review" shows that a library reviewer decided; "open" would mean acceptance on submission with no reviewer.

The `audience` is "unspecified" because the accepted update kept the entry's audience. A denial also yields "unspecified". The other values are "organization", for everyone in the organization, and "groups", for only the groups in `installation_preference_group_ids`.

No `installation_preference` appears because the update was accepted without one; the field is likewise unset on a denial, and otherwise it is "available", "auto_install" or "required". The group list is empty since no groups were chosen, as it would be on a denial.

Publication had not finished, so `publish_completed` is `false` and the published version is empty. If it finishes later, a second accepted record with the same `library_submission_id` arrives with `publish_completed` set to `true`. Had publication completed with the acceptance, there would be one accepted record, already `true`.